Suppose a Claude Approvals policy file refers to `repo/change_risk`. For that reference to work, the classifier definition `.claude/classifiers/change_risk/def.yml` has to load, either beside the policy file or in a directory above it. For a name without the `repo/<name>` form, compare it with the list of policy facts. Both checks are the fix when Claude Approvals, which reports on GitHub pull requests who has yet to approve, refuses the file with a message starting "this names no fact and no usable classifier".